**Copying between the server and sandboxes**

Copying brings attached files into a sandbox and carries agent output back out on self-hosted Claude Managed Agents. It is tied to the preview Files API, and what starts it depends on how sandboxes run:

- **Docker Compose:** it begins as soon as the Files API is turned on.
- **Kubernetes:** the operator enables the Files API and then separately turns on copying.
- **Workers you start yourself:** they require some other method of moving data in and out.